**Our 3P install of Claude Desktop isn't supposed to include Anthropic's plugin marketplaces. So why is the official one on a developer's laptop?**

The likely cause is Claude Code in a terminal. You're right that Claude Desktop adds none of Anthropic's marketplaces on a third-party (3P) install. However, the first time a user starts Claude Code in a terminal on the device, Claude Code registers Anthropic's official marketplace.

This matters for updates, because auto-update is on by default for most of Anthropic's marketplaces, and Claude Code updates plugins from such marketplaces in local Code sessions without asking in Claude Desktop 7.37095.0 or later. Setting `userPluginMarketplacesEnabled` to `false` hides it in the app unless your organization provisions it.